**Is it creating the key that makes Anthropic start recording activity for the Compliance API? We planned to enable now and treat key creation as the real go-live.**

Recording starts earlier than that. Enabling the Compliance API is the step that starts activity recording for your organization, and creating a key is a separate, later step.

On Claude Enterprise, enabling does one more thing: it starts transcript capture for local sessions, which are sessions on users' machines. That capture is specific to Claude Enterprise organizations. If your rollout date is meant to mark when recording and local transcript capture begin, tie it to the moment the Compliance API is enabled.